Two new roles, parent organization owner and parent organization admin, exist for companies administering Claude at the company-wide level. A parent organization stands for a company across all of its Claude Enterprise and Claude Platform organizations. Both roles were added by the admin console that comes with centralized management, the beta Anthropic announced on November 5, 2026.